Most Claude skills do not need every example file that the `init_skill.py` initialization script generates, so unneeded files and directories should be deleted. Real implementation starts with the reusable resources in `scripts/`, `references/` and `assets/`, some of which may have to come from the user. A `brand-guidelines` skill shows why: its brand assets or templates go in `assets/` and its documentation in `references/`, and the user may be the one to supply them. These instructions belong to Step 4 of the plugin-dev plugin's skill-creator guide.